**What workflow patterns offer**

Workflow patterns are repeatable recipes for implementing features with Claude. The evaluator-optimizer, in which a Producer creates output and a Grader evaluates it until it is accepted, is one pattern that has worked well for other engineers. Starting from a proven pattern can save significant time and help avoid common pitfalls that others have already solved. Workflows don't implement themselves, however, and the developer still needs to write the actual code.